Marcus, a marketing analyst at a company on an Enterprise plan, watched colleagues drop a list of jobs into one conversation and get parallel work back from Claude. He couldn't do the same, although the organization had already switched the capability on.

His colleagues were using Projects, the public beta where Claude starts a thread for each task. Marcus held a **Lite** seat, and on Enterprise a member needs a seat type other than **Lite** to use Projects. **Standard** and **Chat** seats both qualify. The fix is to change his seat type at **Organization settings > Members** (claude.ai/admin-settings/members). On a Standard or Chat seat, Marcus selects **Projects** in the sidebar at claude.ai, since those seats don't include Claude Code.